Before switching a Messages API integration to a different Claude model, you can confirm that the new model accepts the web search tool without sending it a trial request. Look the model up in the Models API and follow its capabilities down through server tools to web search. The full path of the value to read is `capabilities.server_tools.web_search.supported`.